A perfect 100% on paraphrase recall and a 389-second sweep of 500 documents went to opus in the extraction-model table of the Claude for Healthcare contracts skill README. The best amendment-chain resolution in family mode (a whole amendment family read in one call) was 93%, reached by fable, against 91% for opus. Fable's recall was 98% and its sweep lasted 463 seconds. Both left 0.2% of documents needing rescue by reader agents. All sweeps ran on a single 18-core laptop at concurrency 32, so the authors ask readers to compare the times relatively rather than trust the absolute seconds.